A product engineer likes the polished look of an internal comparison view her team uses in reviews, and she wonders whether the formal memo recommending a design could be dressed the same way.

Under the trade-study-report skill in the Claude for Manufacturing plugin, it cannot. The skill treats the decision memo as a controlled document: it follows the plant's own trade study template, per `../../shared/artifact-style.md`, and is never restyled. Where no template is on file, Claude uses a plain neutral format and says that the template is missing.

The house artifact style has exactly one use in this skill. It applies to a separate internal comparison view, which the team refers back to in review. The memo itself stays in the plant's format or the neutral one.